Protected health information prompts a specific federal check during privacy triage in Anthropic's claude-for-legal privacy-legal plugin when a covered entity or business associate holds it. The plugin's use-case-triage skill says that any vendor needs a BAA (business associate agreement), that breach notification applies at 500+ records, and that use and disclosure of the information are substantively restricted. It attributes these requirements to the HIPAA Privacy and Security Rules.